**What arguments does `roots/list` take? Can I filter by path?**

There is no filter argument. In the Model Context Protocol (MCP) schema version 2026-07-28, a `ListRootsRequest`, which a server sends to ask the client for its root directories or files, has `method: "roots/list"` and an optional `params` object. The only thing `params` can hold is an optional `_meta`, so you can omit `params` entirely:

```json
{
  "id": "list-roots-example",
  "method": "roots/list"
}
```

`ListRootsRequest` is deprecated as of protocol version 2026-07-28 and remains in the specification for at least twelve months.